How many outside identities does a ferry-timetable chatbot's team have to approve before Anthropic can reach its Google Cloud bucket? The developer guessed one. With domain-restricted sharing on, which confines IAM grants to your organization's members, customer-owned storage for Enterprise Frontier Safeguards (EFS, in beta) needs eight accounts allowed:

```text
anthropic-efs-ingest@anthropic-storage-us.iam.gserviceaccount.com
anthropic-efs-read@anthropic-storage-us.iam.gserviceaccount.com
anthropic-efs-maintenance@anthropic-storage-us.iam.gserviceaccount.com
anthropic-efs-media-erasure@anthropic-storage-us.iam.gserviceaccount.com
anthropic-efs-verify@anthropic-storage-us.iam.gserviceaccount.com
anthropic-efs-transcripts@anthropic-storage-us.iam.gserviceaccount.com
anthropic-efs-review@anthropic-storage-us.iam.gserviceaccount.com
service-123456789012@gs-project-accounts.iam.gserviceaccount.com
```

Seven of them belong to Anthropic and share the `anthropic-storage-us.iam.gserviceaccount.com` domain. The eighth is the Cloud Storage service agent of the team's own project. It is on the list because it uses the key that encrypts the bucket. The developer replaces `123456789012` with the real project number; the other seven addresses are copied unchanged.